A research coordinator at a small device company closed her laptop halfway through drafting a trial protocol with Claude Code. The next morning she wanted to know whether the statistics and operations part had finished, without rereading hundreds of lines.

She was using the clinical-trial-protocol skill from Anthropic's anthropics/life-sciences repository, which records its progress in files under `waypoints/`. Step 4 of that skill, the operations and statistics subskill, updates `waypoints/intervention_metadata.json` when it finishes. It makes two changes: it adds "04-protocol-operations" to the `completed_steps` array, and it sets `protocol_status` to "sections_complete".

She can open that file and look for both values. The status "sections_complete" means the protocol sections have been generated, while the final concatenation into one document is still pending in Step 5.